`TaskProgressMessage` is a dataclass in the Python Agent SDK that subclasses `SystemMessage`. The SDK emits it periodically with progress updates for a running background task, meaning work tracked outside the main turn. Its `description` holds the current status description, `usage` is a `TaskUsage`, and `last_tool_name` names the last tool the task used. Both `tool_use_id` and `last_tool_name` are optional and default to `None`.

```python
@dataclass
class TaskProgressMessage(SystemMessage):
    task_id: str
    description: str
    usage: TaskUsage
    uuid: str
    session_id: str
    tool_use_id: str | None = None
    last_tool_name: str | None = None
```